Three pull requests arrive for Kenji, who maintains a shared repository of agent instructions. All three contributors packaged a PDF workflow, and they labelled their work `PDF-Processing`, `-pdf` and `pdf--processing`. Kenji needs to explain in review why none can merge as written.

These are Agent Skills, and the label is the `name` field in each `SKILL.md` file. Every submission breaks a different rule:

```yaml
name: PDF-Processing  # uppercase not allowed
```

```yaml
name: -pdf  # cannot start with hyphen
```

```yaml
name: pdf--processing  # consecutive hyphens not allowed
```

Kenji suggests `pdf-processing`, which is valid because it uses lowercase letters and a single hyphen in the middle. For future contributors he adds two more valid models to his review notes, `data-analysis` and `code-review`, and reminds them that the directory must carry the same name.